Ahead of any first touch with a single named target account, a seller can lay out the pursuit in advance: the reason the timing is now, the people who have to move, a way in, the opening three touches and the point at which to walk away. Designing that plan is the role of `pursuit-plan`, a skill in Humantic AI, Inc.'s Humantic AI plugin for Claude.